**Can I see what something will cost before Claude spends my Adaption credits?**

You can. In the Adaption plugin for Claude, every tool that spends credits supports an estimate mode, which lets Claude show you the cost before anything launches. That covers six kinds of operation: adaptation, augmentation, translation, localization, generation and training. If you are about to translate a dataset or start a fine-tuning run through your Adaption account, for example, you can ask Claude for the estimate first and look at the cost before deciding whether to go ahead.